The SWA Agent socket has a different path on each platform, and spiffe-helper needs the right one to fetch an Idira Secure Workload Access (SWA) identity token for the Claude API. In `helper.conf` on VMs and bare metal:

```text
agent_address = "/run/swa-agent/api.sock"
```

On Kubernetes:

```text
agent_address = "/tmp/swa-agent/public/api.sock"
```

The Kubernetes sidecar reaches the socket through a `hostPath` volume that mounts `/tmp/swa-agent/public` at the same path. Mount that directory, not the socket file, so the mount still works after the SWA Agent restarts.